**String or list: the two shapes of `tool_result` `content`**

`content` holds a tool's output inside a Claude API `tool_result` block. One shape is a plain string:

```json
{
  "type": "tool_result",
  "tool_use_id": "toolu_01A09q90qw90lq917835lq9",
  "content": "15 degrees"
}
```

The other is a list whose blocks may be of type `text`, `image`, `document` or `search_result`. Results for computer use and browser use member tools accept fewer types: just `text` and `image`, and for browser use one additional `browser_state` block.